**Letting Claude Code reach an IP-restricted GitHub Enterprise Cloud organization**

Anthropic-hosted Claude Code cloud sessions and Code Review need two changes in a GitHub Enterprise Cloud organization that limits access by IP address. The Claude GitHub App makes some requests on users' behalf and others as an installation, and the inheritance setting handles only the installation requests. Add an allow list entry for Anthropic's outbound IP addresses, and alongside it turn on the setting called IP allow list inheritance for installed GitHub Apps.